During a late-night debugging session, a solo developer making a virtual book-club app logs the return value of every call to the video library. He sees 0, 1, 2 and 3 in the log and has no idea which ones are bad.

These are `ZoomVideoSDKErrors` values from the Zoom Video SDK for Windows. The troubleshooting guide in the Zoom plugin of Anthropic's knowledge-work-plugins repository explains them. Code 0 is Success, so nothing needs fixing. Code 1 is Wrong_Usage: an API was called incorrectly, and the guide says to check the API documentation. Code 2 is Internal_Error, an SDK internal error that often means video is not ready yet; the guide's checklist suggests waiting for `status.isOn == true`. Code 3 is Uninitialize, meaning the SDK was not initialized, and the remedy is to call `initialize()` first.